**I figured finished, idle subagents stop counting against the thread cap in Managed Agents. We keep a session going for a long time, so does that hold?**

It doesn't. A Claude Managed Agents multiagent session (beta) allows at most 25 child threads, the threads other than the session's primary one, and idle threads count until they are archived. To take an idle thread out of the count, archive it, here with the Python SDK:

```python
client.beta.sessions.threads.archive(thread_id, session_id=session_id)
```

Two kinds of thread are exempt from the 25: advisor threads, used when the agent consults an advisor mid-turn, and the threads of a workflow run started through dynamic workflows. Workflow runs have separate server-set thread limits.